A general counsel asks her team one thing about a new product: can it go out, and who has to sign? The memo template in the `/oss-review` skill of Anthropic's claude-for-legal ip-legal plugin puts that answer near the top.

After the work-product header come the review date, the scope (dependency list, single library or outbound code) and the deployment model (SaaS, binary, internal or embedded). Next is a two-sentence bottom line saying whether this can ship and what has to happen first, with the number of packages reviewed, counts by classification and by severity, and the named approver. Top-of-memo flags follow, then per-package blocks grouped by severity, a jurisdiction note, and an outbound check if applicable. The memo template ends with approval routing from the practice profile, the team's configuration file, covering who approves and what triggers automatic escalation.